The AI Fluency for Educators course on Claude Academy acknowledges that building teaching materials with an AI assistant saves time, but it locates the real transformation in quality. By quality it means materials that build coherently, align with objectives, and embody the educator's pedagogical vision. One of the key takeaways of Lesson 4 states the priority directly: focus on coherence and quality, not just efficiency.